**Moving from the beta Claude Code GitHub Action to v1. What value should `mode` have now?**

None. Delete the `mode` input from the step's `with:` block. The beta version of `anthropics/claude-code-action` had that input, but v1 detects the mode automatically, so nothing replaces it.

What you still control is the optional `prompt` input. Supply one and Claude follows those instructions. Omit it and Claude responds to the trigger phrase, which defaults to `@claude`. Removing `mode` is one part of the upgrade, alongside changing `@beta` to `@v1` in the `uses` line, renaming `direct_prompt` to `prompt`, and moving CLI options into `claude_args`.